When an employer needs a new policy on a topic such as 'remote work', 'parental leave' or 'PTO', the rules may not be the same in every state or country where it has staff. Anthropic's anthropics/claude-for-legal repository covers this task with a skill that takes the topic as its argument and produces the policy plus state supplements wherever the law diverges across those places. Requests like "we need a policy on", "update our [topic] policy" and "draft a [topic] policy", or a named policy gap, are its intended triggers. That skill is `/policy-drafting`, part of the employment-legal plugin.